**Installed, default, running: degrees of readiness in a cloud sandbox**

The word "pre-installed" covers several situations in the cloud sandboxes of Claude Managed Agents (beta), the isolated Linux containers used by `cloud` environments. Sorting the software by what must happen before use explains many first-run surprises.

**Ready by its plain command.** Typing `node` starts Node.js 22 and typing `ruby` starts Ruby 3.3, since those versions are the defaults. Node.js projects can use npm, Yarn, pnpm or Bun, and Ruby projects have Bundler and RubyGems.

**Installed, waiting for a shell switch.** Node.js 24 is present, and one line selects it for the current shell:

```bash
source use-node-24
```

Ruby 3.1 and 3.2 follow the same pattern. Each has a `use-ruby-*` script on `PATH`, the list of directories that the shell searches for commands, and sourcing that script switches the current shell.

**Installed, not running.** The PostgreSQL 16 and Redis 7 servers are on disk along with their clients, `psql` and `redis-cli`. Neither server runs by default, so a client has no local server to reach until one is started.

**Reached through a language.** SQLite is available by way of language bindings, for instance the `sqlite3` module in Python.

**Installed, off the search path.** Chromium sits at `/opt/pw-browsers/chromium`, where Playwright uses it for browser automation. It is not on `PATH`, so the shell will not find it by name.

**Limited.** `docker` is listed for container management, with limited availability.

**Absent.** Firefox and WebKit are not installed.